No API key appears anywhere in the Claude API quickstart programs. Ruby calls `Anthropic::Client.new`, Rust calls `Client::from_env()?`, PHP writes `new Client()`, and Java uses `AnthropicOkHttpClient.fromEnv()`, all without arguments. The credential comes from outside the program. A developer who has signed in through the `ant` CLI gets those credentials applied automatically, with one exception: the sign-in is not used if a key has been set in the environment variable that the Anthropic SDKs read on their own, `ANTHROPIC_API_KEY`.

```bash
# option 1: sign in with the CLI
ant auth login

# option 2: set an API key
export ANTHROPIC_API_KEY="sk-ant-..."
```